Kenji works on a cloud platform with hundreds of distinct operations, and a handful of task-shaped tools cannot cover what agents might need. For services this large, such as Cloudflare, AWS or Kubernetes, Anthropic's April 22, 2026 article on the Model Context Protocol (MCP) says a toolset grouped by intent likely won't be enough. It recommends designing the MCP server for code orchestration: expose a thin tool surface that accepts code. The agent writes a short script, the server runs it in a sandbox against the API, and only the result returns. Anthropic names Cloudflare's MCP server as the reference example. Its two tools, `search` and `execute`, cover about 2,500 endpoints in roughly 1K tokens. Kenji's server would likewise offer a few code-accepting tools and run the agent's scripts in a sandbox.